After a reorganization, an IT coordinator tidied up old user groups. Two days later the mobile developers report that their team's Claude Code configuration seems to be gone, although nobody touched the configuration itself.

Deleting a group has this effect on Claude Code managed settings. When a group with an assigned managed-settings profile is deleted, the profile no longer applies through that group. The Claude Compliance API records the event as `org_claude_code_managed_settings_assignment_deactivated`, so the coordinator can check whether the cleanup caused the symptom:

```http
GET /v1/compliance/activities?activity_types[]=org_claude_code_managed_settings_assignment_deactivated
```

The record is about a deleted group. Deletion of the profile itself is a different activity, `org_claude_code_managed_settings_profile_deleted`, and adding that name to the `activity_types[]` array lets her tell the two causes apart.